**Workload Identity Federation rules for isolating workloads**

A Workload Identity Federation rule enabled in only one workspace is the preferred way to confine a Claude Managed Agents (beta) workload to that workspace. Where you cannot use one, authenticate with an API key scoped to the workspace instead. The confinement matters because workloads with different trust levels belong in separate workspaces, and a workload that has access to several workspaces can act in any of them.